The Claude API credits included with Max, Ultra, and Team plans arrive in the linked Claude Console organization each billing cycle, shortly after the plan payment is processed. Annual plans receive them monthly. Whatever is unused expires at the end of the billing cycle, or monthly on annual plans, and nothing rolls over.